The preserved-thinking measurement request is a Claude Messages API call that tests whether replayed `thinking` blocks survive the prefix check. It uses a beta header, and `messages` holds the complete history with thinking blocks unchanged:

```http
POST /v1/messages
anthropic-beta: thinking-binding-controls-2026-08-01

{"model": "<the target model>", "max_tokens": 4096,
 "thinking": {"type": "adaptive", "block_binding": {"prefix_mismatch_behavior": "drop_block"}},
 "system": ..., "tools": [...],
 "messages": [ ...the full history with thinking blocks replayed verbatim... ]}
```